**White at rest, `#F5F4ED` under the pointer**

A white `#FFFFFF` fill that turns `#F5F4ED` on hover, words in `#141413`, a `#87867F` border and a `#D97757` logo together make up the light Claude button. Claude Platform OAuth, a Beta Service that might not be suitable for production use, uses it for signing in with Claude and for Linked billing. Four of the values appear as CSS variables in the `.claude-button` rule:

```css
--claude-button-fill: #FFFFFF;
--claude-button-fill-hover: #F5F4ED;
--claude-button-text: #141413;
--claude-button-border: #87867F;
```